**"Add to project" in Claude chats**

"Add to project" moves a standalone Claude chat into a project. It is found in the menu that opens from the dropdown arrow next to the chat name. Choosing it brings up the "Move chat" modal, where you browse or search for the correct project and click on it to move the chat. The same dropdown menu also removes a chat from a project or moves it between projects.